**Tiny data markers on a large chart sent to Claude**

Markers a few pixels wide lose positional precision when Claude downscales a big chart. One remedy is a high-resolution-tier model. Another is to cut out the area around the markers and send only that piece. The piece becomes Claude's entire image, so a reported point of (20, 45) is measured from the piece's top-left corner. If the cut began at (800, 300) in the chart and wasn't resized, the marker sits at (820, 345). The amount added is the crop origin offset.